**The `"none.invalid"` entry in `allowedEgressHosts`**

`"none.invalid"` is the entry that administrators of Claude Desktop on third-party (3P) add to `allowedEgressHosts` when all of its other entries are objects and the built-in browser should be allowed no site. It's needed because object entries don't count for the built-in browser, so an all-object list sets no limit on it.

The entry isn't sufficient in one case. When `builtinBrowserDefaultDomainPolicy` is `block` and Claude Desktop is 20.12914.0 or later, `"none.invalid"` doesn't close the sites in `builtinBrowserAllowedDomains`, so that list must be emptied as well:

```json
{
  "builtinBrowserAllowedDomains": []
}
```